# Decision Guide: Choosing a Surface for a Zoom Contact Center Integration

A developer who follows the Contact Center Integration guide in the Zoom plugin (a partner-built Claude plugin in anthropics/knowledge-work-plugins) has to settle where the integration will run. The guide calls this choosing the surface, and it offers three candidates: a Contact Center app in the Zoom client, a website embed, and native mobile. Each comes with its own technical approach.

**Will it run inside the Zoom client?** Build a Contact Center app. The guide directs this surface to engagement APIs and events, with state kept by `engagementId`, so that stored data is tied to a particular engagement.

**Will it sit on a web page?** Build a website embed. Here the recommended tools are campaign/web SDK scripts, used with readiness gating.

**Will it ship as an Android or iOS app?** Take the native mobile route and follow the Android/iOS SDK service lifecycle patterns.

| Surface | Approach the guide recommends |
|---|---|
| Contact Center app in Zoom client | Engagement APIs/events, state by `engagementId` |
| Website embed | Campaign/web SDK scripts with readiness gating |
| Native mobile | Android/iOS SDK service lifecycle patterns |

The channel is another item in the guide's plan. Its core architecture includes a step that starts a channel service, and it names four such services: chat, video, ZVA and scheduled callback. The guide does not say which of these channels goes with which surface.